**Three skills for scientists who want AI results they can verify**

Scientists working with AI may want analysis help while keeping sensitive data to themselves. They may also want replies that show the code, assumptions and sources behind them, so that each answer is open to checking. A further goal is delegating an entire workflow and having a way to test how far the outcome deserves trust. All three are the stated learning outcomes of Claude Academy's beta course AI Fluency for Scientists.